**Ending the update prompt on a one-person Mac**

A Mac administrator keeps walking to staff attorneys' desks to type his password. Each attorney has a Mac of their own with a standard account, and macOS shows **An update is ready to install. Claude is trying to add a new helper tool.** before Claude Desktop updates.

For a Mac that one person uses, he can stop the message by deploying the `.pkg` installer of Claude Desktop 7.37095.0 or later, following the procedure called "Update Claude Desktop on Macs with standard user accounts". Updates then install without the message once the attorney has signed in to Claude for Government. Should the message return, he deploys the `.pkg` again the same way.

This fix is for single-user Macs. On a Mac that several people use, the `.pkg` doesn't stop the message for everyone.